**The MCP Inspector shows my credentials as dots in the Network tab. So they're never stored, and I can screenshot any tab safely?**

Neither assumption holds. In the MCP Inspector web client's Network tab, credential values in headers and bodies display as `••••••••`, but the log keeps them as sent. A **Reveal** toggle, one per body and one per headers table, shows them. **Export** writes redacted copies.

Three things are removed when the entry is captured and cannot be revealed later: credential query parameters in a URL, webhook signing secrets, and truncated JSON bodies.

Be more careful with the Protocol and Console tabs. The webhook signing secret is masked in Protocol too, but otherwise those two tabs show traffic exactly as sent, so check them before taking a screenshot.